**Suppose my script invites someone to our Claude Enterprise organization and then it turns out I used the wrong address. Can the Admin API take the invitation back too?**

Yes. The Admin API handles invites in both directions: it can send an invite to join a Claude Enterprise organization, and it can withdraw one. Anthropic listed both actions in its Claude changelog on July 14, 2026, when it announced user management through the Admin API as a beta for all Enterprise organizations. Invite requests, like member requests, work without a beta header.